**Q: I've connected QuickBooks Payroll. Does that mean Claude's payroll-prep skill can submit the payroll for me?**

It does not. In Anthropic's small-business plugin, the payroll-prep skill tells Claude not to submit payroll: Claude gets the run ready, and the owner is the one who submits it. The skill never calls `run_payroll`, the Gusto tool that runs a payroll. The rule holds for QuickBooks Payroll exactly as it holds for Gusto, because, in the skill's words, "a connected payroll system is not permission to run payroll." With Gusto, Claude can stage the run after the owner explicitly approves it. The QuickBooks Payroll connector has no run-staging write, so the outcome there is a validated run sheet that the owner keys in.